Lena's dashboard counted every handoff to a helper agent until her team upgraded, and now the counter sits at zero. Her code looks for tool calls named `"Task"`, and that name still shows in the startup tool list, which makes the bug harder to spot.

The Claude Agent SDK uses two names for the tool that spawns subagents. It appears as `"Agent"` in `tool_use` blocks but as `"Task"` in the `system:init` tools list. Before Claude Code v2.1.63, `tool_use` blocks also named it `"Task"`, which is why her check used to work. To keep detection working across SDK versions, match both values in `block.name`. In Python, with `ToolUseBlock` imported from `claude_agent_sdk` and `block` taken from `message.content`:

```python
if isinstance(block, ToolUseBlock) and block.name in ("Task", "Agent"):
    print(f"Subagent invoked: {block.input.get('subagent_type')}")
```